During an Inference hooks circuit breaker trip, a signed prompt with no user content in it may reach your AI security server, the verdict service of a Claude Enterprise organization. This is Anthropic checking whether the server has recovered. Respond as you would to any request; a server built only for files is not exempt. The identical prompt arrives when **Test connection** is run, and that test doesn't count toward the breaker. Its `source.application` value is `config-test`.